**Sending an image and its instruction together to Claude**

A picture and the request about it can travel in one user turn of a Claude API call. The Claude Cookbook's Python vision-with-tools recipe does this for a nutrition label: it places the base64 PNG block at the start and follows it with this text block.

```python
{
    "type": "text",
    "text": "Please print the nutrition information from this nutrition label image.",
}
```

No second message is used for the prompt. Both blocks, image then text, are items in the `content` list of a single message with `"role": "user"`, which the recipe stores in `message_list`.